A developer who needs a firm upper bound on what Claude's thinking can cost will not get it from `effort`, since that Claude API parameter steers thinking depth without guaranteeing any number of tokens. The firm bound comes from `max_tokens`. Because thinking and response text both draw from that one allowance, the limit must be high enough to fit the two. A response that returns `stop_reason: "max_tokens"` has reached the ceiling and stopped there.